# Design note: a host inventory report for Claude Tag Bundles

**Goal.** Produce a report of the hosts that each Claude Tag Bundle allows or blocks. Domain entries are the records added to a Bundle to control which services Claude can reach, and each one allows or blocks network requests to the hosts it names. The report reads them with the Python SDK through the Claude Tag API, which is in beta for Claude Enterprise organizations.

**Collection.** For each Bundle, call the list method with its `capp_` ID:

```python
client = anthropic.Anthropic()

for domain in client.beta.organization.claude_tag.bundles.domains.list(
    "capp_011CZkZjLP1cWxj5EtMmdgbq"
):
    print(domain.id, domain.match.hosts)
```

Entries arrive newest first in a paginated list, and the iterator requests more pages on its own. Spot checks of one entry use `client.beta.organization.claude_tag.bundles.domains.retrieve("apr_...", bundle_id="capp_...")`.

**Completeness.** Entries made in claude.ai are part of the list, so they need no second collection path. Credentials do need one: the list omits hosts that credentials allow, and the report must read each Bundle's credentials as well.

**Read-only entries.** Some entries can be read-only. The report marks them, so that nobody plans an API update or deletion that the API can't perform.

**Labels.** Rows for block entries carry the label "blocked by entry". A block entry is created with `action={"type": "block"}` to refuse requests to a host that Claude could otherwise reach, and by default it matches all ports, methods, and paths. The report shows each block's match fields so that a narrower block is visible. It avoids the word "unreachable", because some routes, such as opening a page with Claude's fetch tool, aren't stopped by a block entry.